**Q: Since there's no server endpoint to host, Zoom WebSockets must be the easier option to set up. Correct?**

The Zoom plugin guide "Retrieve Meeting Details and Subscribe to Events" rates setup the other way. Its comparison calls WebSocket setup more complex because Server-to-Server (S2S) OAuth is required. In practice, you create an S2S OAuth app in the Zoom Marketplace portal, configure a WebSocket Event Subscription, get its subscription ID and authenticate the connection with an access token. Webhook setup is described as simpler, needing just an endpoint URL. The endpoint you mention appears under security in that comparison, where webhooks require a public endpoint plus signature verification.